An IT group at a furniture manufacturer runs its internal tools through Microsoft's cloud. One of its developers is adding an assistant that answers questions about assembly-line maintenance manuals, and she wants Claude Opus 5.6 behind it. During setup she has to decide how the model is hosted, and she isn't sure the choice matters.

It does matter. Claude Opus 5.6 is available on Microsoft Foundry, but there it requires the hosting option named **Hosted on Anthropic**. She should select that option when setting up the model for the maintenance assistant. The model ID needs no special handling: on Microsoft Foundry it is `claude-opus-5-6`, the same string used on the Claude API. So her Foundry setup comes down to two settings, the **Hosted on Anthropic** option and the ID `claude-opus-5-6`.